**Q: How did spotting production problems change at etoro once it had Claude agents?**

Detection moved from people to agents. Anthropic's etoro case study, which covers the trading platform's 2026 work with Claude, says that before the agents, production issues came to light through customer reports or manual log checks. After etoro deployed its agents, which are built on Claude Code, the agents watched the logs and every release. Most of what they found was fixed within hours, according to the case study. That timing applies to most of the agents' findings, not all of them.